How long before a beginner has anything useful? The owner of a small online furniture shop asks this while deciding whether to spend evenings learning to build his own advertising tools.

One reported timeline comes from Anthropic's January 2026 article about its growth marketer Austin Lau. One week after he decided to follow a colleague's guide to installing Claude Code, Lau had built two workflows. The first was a Figma plugin that generates ad creative variations with a single click. The second was a Google Ads copy workflow that helps him brainstorm and refine ad copy and then exports it to upload-ready CSV files. According to the article, work that used to take 30 minutes per ad came to take 30 seconds. Those figures describe Lau's own experience, and he had written no code before starting.